An engineer at a small logistics company has one user-interface component that bothers her every time she opens it. She knows exactly which piece of code needs attention and wants to point a tool at it herself.

Code Simplifier, a plugin in the Claude plugin marketplace, accepts direct requests of this kind. The agent works proactively on recently modified code, but its listing says users can also ask it to review specific files or code sections. The listing offers two example prompts:

- "simplify this component"
- "refine the recently changed functions for clarity."

The first suits the engineer's case, since she has a single component in mind. The second is aimed at functions that have just been edited. With either request, the agent's stated purpose is to improve clarity, consistency and maintainability while preserving all original functionality and behavior.